**New to Claude Tag here. How do I make it post a status update every morning? Is there a cron syntax I need to learn?**

Plain language does it. In Claude Tag, you create a scheduled job by sending one message that describes both the schedule and the work:

```text
@Claude every weekday at 9am, read the open threads in this channel, check the tickets and pull requests linked in them, and post a one-line status per item. Skip anything with a ✅ reaction.
```

Notice the phrase "a one-line status per item". Naming the output format in the job keeps recurring posts scannable. Two details to adjust for: schedules run in UTC, so add your timezone (for example "9am Pacific"), and a job can run at most once an hour.